A tarot-themed mobile game needs Claude to keep its card readings short. The developer knows Rust well, so she opens a pair of braces after the request type's name and starts listing fields, including the instruction about length. The build fails.

Types in Anthropic's Rust SDK (in beta) can't be written as struct literals; that syntax doesn't compile. Values are assembled through methods. Every optional field has a setter with the field's own name, so the system prompt is set by `system`:

```rust
use anthropic::types::messages::{MessageCreateParams, MessageParam};

let params = MessageCreateParams::new(
    "claude-opus-5-6",
    [MessageParam::user("Give a reading for The Tower.")],
    16000,
);
let params = params.system("Be brief.");
```

Some types have several required fields. For those, she starts with `builder()` and ends with `build()`, again without braces and field lists.